Omar, a technical writer, wrote out his procedure for drafting release notes so that Claude could reuse it. He saved it as `.claude/skills/release-notes.md`, but it is missing from the list of what Claude has available in the project.

He is making a Claude Code skill, and a skill must be a folder with a file named `SKILL.md` inside. A Markdown file placed directly at `.claude/skills/name.md` does not appear in `/skills`, the command that lists available skills from project, user, and plugin sources.

The required layout is `.claude/skills/name/SKILL.md`, so Omar creates a folder and moves his file into it under the new name:

```bash
mkdir -p .claude/skills/release-notes
mv .claude/skills/release-notes.md .claude/skills/release-notes/SKILL.md
```

He can run `/skills` afterward to check that the skill is listed.